An account manager at a restaurant menu-planning service is asked to find out why a catering chain still hasn't been moved to zero data retention (ZDR). The engineers can tell her only that the chain's user profile, its end-customer record on the Claude API, shows a `data_retention_exemption` status other than `active`. The response gives no reason.

Troubleshooting therefore begins with the end customer, who applied to Anthropic directly. She asks two questions in order:

1. Is the application in review, declined, or still approved? Anthropic's review can take several weeks, and an approval can be withdrawn.
2. Did the chain link the user profile to the organization that Anthropic approved?

Only after those answers does the service check its own setup. Throughout, the chain's requests remain in the workspace with 30-day retention.